A developer who wants to learn how key prompting techniques are worked into complex prompts for real world use can find a five-lesson course on that topic from Anthropic. The course is published on GitHub in the repository anthropics/courses, alongside four other educational courses from the company. Its title is "Real world prompting", and Anthropic describes it as a comprehensive real world prompting tutorial.